Priya is the finance lead at a small startup on Claude's Team plan. Before asking a background assistant to build a financial model, she wants to know whether that work comes out of a separate allowance or the one her team already uses for chatting and coding.

The answer for Claude Duet, Anthropic's proactive agent for work, is that it shares the existing allowance. Within a plan, work done with Claude Duet uses the same limits as Claude and Claude Code. How much a task consumes depends on its complexity: Anthropic notes that more complex tasks, with building a financial model as its example, can use more than a typical conversation. Priya should therefore expect her model to possibly take a larger share of her plan's limits than an ordinary chat with Claude would.